Priya, the only engineer at a small logistics firm, wants an assistant that runs scripts against shipment files and works through multi-step jobs. She has started writing her own loop that calls a model, executes its commands in a container and trims the history when it grows too long, and she would like to stop maintaining it.

Claude Managed Agents fits her case. It is Anthropic's hosted runtime for stateful, tool-using agents, and Anthropic handles the sandbox, the tool execution and the context management, which are the three pieces she was building by hand. In the Anthropic Python SDK she creates an environment, an agent and a session through `client.beta.environments`, `client.beta.agents` and `client.beta.sessions`.

The hosted runtime is not the right choice for everyone. A developer who needs full control over the agent loop and deployment should use the Claude Agent SDK instead.